**Claude's vision and coding abilities for web interfaces**

Claude's vision and coding abilities work together when someone wants a webpage built. A person describes what they want in words and uploads images, and Claude transforms both into a working web interface. A portfolio site is one example. Paired with a resume and past projects, Claude can create a portfolio that reflects two things at once: the person's professional narrative and the design style that the person prefers.